**Does BoardWise keep or pass along details about my case?**

According to its listing on the Claude marketplace, it does not. BoardWise is a read-only educational MCP server that Claude can use to help licensed professionals with state licensing-board matters, and the listing's statement on data reads: "No personal or case data is transmitted, stored, or sent to third parties." The claim covers two kinds of data, personal data and case data, and rules out three actions: transmitting it, storing it, and sending it to third parties.